Append-only tool changes are what the Claude API beta `inline-tools-2026-09-15` offers to conversations that replay `thinking` blocks. Preserved thinking verifies a replayed block only if the conversation before it is unchanged. Adding, redefining or withdrawing a tool through a new `role: "system"` message leaves everything already sent in place, so earlier thinking keeps verifying. The protection ends at the messages themselves: once a definition message has been sent, rewording it or deleting it counts as an edit like any other.